To find the library for calling the Claude API from Java, look on Maven Central. A dependency there is identified by a group ID and an artifact ID, and a build file needs both values exactly. For the Anthropic SDK for Java, the group ID is `com.anthropic` and the artifact ID is `anthropic-java`, so the listing appears at central.sonatype.com/artifact/com.anthropic/anthropic-java.